**Ways to change model, authentication, routing or features in Claude Code**

Someone who wants Claude Code to use a different model, authenticate another way, route its requests elsewhere or switch a feature on or off can often do it in more than one place. An in-session command like `/model` is one option, a CLI flag is another, and a settings file field is a third. Environment variables are the fourth: Claude Code reads them to control these kinds of behavior, and many of those behaviors overlap with what the other three routes configure.